# Worked example: the `add_expense` action in the email agent demo

This example comes from the UI State and Components Specification for the email agent in anthropics/claude-agent-sdk-demos, a TypeScript demo of the Claude Agent SDK. The goal is to record an expense in persistent UI state and then show a chart in chat.

The file `agent/custom_scripts/actions/add-expense.ts` has two exports. One is `config`, an `ActionTemplate` holding `id`, `name`, `description`, `icon` and a `parameterSchema` object with `properties` and `required`; for this action `amount`, `category`, `description` and `date` are required. The other is an async `handler` that takes the parameters and an `ActionContext` and resolves to an `ActionResult`. A shortened handler, with the total updates left out:

```typescript
export async function handler(
  params: { amount: number; category: string; description: string; date: string; emailId?: string },
  context: ActionContext
): Promise<ActionResult> {
  try {
    const stateId = 'financial_dashboard';
    let state = await context.uiState.get<FinancialDashboardState>(stateId);
    if (!state) {
      state = { expenses: [], income: [], categories: {}, monthlyTotals: {} };
    }
    state.expenses.push({
      id: `exp_${Date.now()}`,
      amount: params.amount,
      category: params.category,
      description: params.description,
      date: params.date,
      source: params.emailId || 'manual'
    });
    await context.uiState.set(stateId, state);
    return {
      success: true,
      message: `Added $${params.amount} expense in ${params.category}`,
      components: [{
        instanceId: `comp_${Date.now()}`,
        componentId: 'spending_chart',
        stateId
      }]
    };
  } catch (error) {
    context.log('Error adding expense', { error: String(error) });
    return { success: false, message: `Failed to add expense: ${(error as Error).message}` };
  }
}
```

The two `uiState` methods, which the specification adds to `ActionContext`, explain the shape of this code. `get<T>` resolves to `T | null` and yields null for a state that doesn't exist, so the handler falls back to an empty dashboard. `set<T>` writes the entire state and resolves to `void`, so the handler edits its copy and saves the complete object.

On success the result carries one entry in `components`, which asks for `spending_chart` bound to the state just saved. When anything throws, the catch block writes a log line and reports `success: false` with the error's message.